**New to Claude Code here. I use fullscreen mode, and a coworker warned me that after the conversation gets compacted a few times I can't scroll back to the beginning. True?**

Your coworker is describing older behavior. Before version 2.1.224, fullscreen mode in Claude Code kept only the most recent interval of pre-compaction history in scrollback, so repeated compactions put the earlier messages out of reach. The 2.1.224 release of August 7, 2026 improved fullscreen mode to keep the full pre-compaction history in scrollback across repeated compactions. On that version or a newer one, you can scroll up through messages from before the first compaction as well as the latest. This improvement applied to fullscreen mode specifically.